**`/background [prompt]` in Claude Code**

`/background`, also available under the alias `/bg`, detaches the current Claude Code session so that it runs as a background agent, which frees your terminal. An optional prompt sends one more instruction before the session detaches. Afterward, monitor it from the shell:

```
claude agents
```

A different command, `/fork`, copies the conversation into a new background session while the current one keeps running.